`contact_center:read:flow:admin` is the granular OAuth scope for four Zoom Contact Center Flows endpoints: Get a flow, Export a flow, List flow's entry points, and List entry points. It is not the scope for List flows, which is mapped to `contact_center:read:list_flows:admin`. Both mappings appear in the scopes reference bundled with the Zoom plugin, a partner-built plugin in Anthropic's knowledge-work-plugins repository.